Lucía manages client projects at a design studio that shares Slack Connect channels with other organizations and invites freelancers as guests. She asks the administrator how the studio's Claude Code agent was set to respond in those channels, and when that last changed.

The administrator queries the Compliance API at `GET /v1/compliance/activities` for `ccr_agent_updated` and reads `guest_policy`. This field is the agent's response policy, after the update, for Slack channels containing guest users and for Slack Connect channels. Its values are "allow", "restrict", "channel" (the agent answers using only that channel's own content and configuration) and "default" (the agent-specific policy was removed, so the agent inherits the surrounding default).

One exception matters for Lucía: in Slack Connect channels, "allow" gives at most "channel" access. The field appears only on updates that changed the policy.